**Q: We keep arguing over whether paralegals can use AI for first drafts, and over which vendor to buy. Surely the policy-starter skill recommends an answer?**

It tells Claude not to. The policy-starter skill in Anthropic's ai-governance-legal plugin leaves hard calls to the attorney, and it uses your first question as its example: "Should paralegals be permitted to use AI for first-draft work?" is a `[review]` item, meaning a flagged choice point, and not a recommended position. A related rule covers purchases and penalties. Claude is instructed not to recommend a specific vendor, tool or consequence. Those points get a `[review]` flag along with context on what a typical decision would be, not what your decision should be.